**Office Agent usage by Office product**

An administrator checking whether members use Office Agent more in Word than in Excel gets separate figures for each product. Activity is divided into `word`, `powerpoint`, `outlook` and `excel`, one metrics object per Office product. The parent field that holds all four is `office_metrics`, of type `BetaAnalyticsOfficeMetrics`. Claude Enterprise organizations receive it from the Claude API's beta List User Activity endpoint, `GET /v1/organizations/analytics/users`, when they call it with a `read:analytics` API key.